`dotnet add package Anthropic.Bedrock --version 0.14.1` adds the Anthropic C# SDK for Claude on Amazon Bedrock's `bedrock-runtime` endpoint. Two constraints come with it. The `AWS_REGION` environment variable has to be set, because version 0.14.1 cannot use the region from the AWS configuration file. A project that also references the `Anthropic` package keeps it below version 13. Anthropic's model-listing example needs the second package below, AWS's Bedrock client.

```bash
dotnet add package Anthropic.Bedrock --version 0.14.1
dotnet add package AWSSDK.Bedrock
```